**Schema notes: copying Plugins API objects into a database**

Mirroring a Claude Enterprise organization's plugin data means choosing keys and column comments for each object type that the Plugins API returns.

*Marketplaces.* A `plugin_marketplace` object supplies `id`, `name`, `owner`, `source`, `sync_status`, `last_sync_ended_at`, `last_sync_read_sha`, `default_installation_preference` and `created_at`. Key the table on `id`. Renames need no handling, because `name` is fixed for the marketplace's lifetime. `owner` can reuse the structure you defined for a plugin's `owner`, since the shape is identical. `source` takes four values: `manual`, `github`, `gitlab` and `public_git`.

Avoid calling a column "last successful sync". `last_sync_ended_at` is the finish time of the newest attempt, successful or not, and it equals the creation time for a connected repository that has not yet synchronized. `last_sync_read_sha` belongs in a "commit read" column, because served versions may originate from another commit.

*Installation settings.* These control who can use an organization-owned plugin and have no `id`, so the key is the pair of plugin and target. A successful removal echoes that pair:

```json
{
  "type": "plugin_installation_setting_deleted",
  "plugin_id": "plugin_01Hq3vX8kZcN2mB7pR4tY9wL",
  "target": { "type": "organization" }
}
```

An incremental job that watches the plugin's `updated_at` misses removals, because that timestamp does not move. The Activity Feed is where they are recorded.

*Shares.* A share is access that a member grants to their own plugin. Its `granted_at` starts as the time of the grant and is replaced by the time of any later change the owner makes in claude.ai, so it cannot serve as a permanent "first shared" date. The list arrives in descending `granted_at` order.